**Three of us keep tweaking our agent's prompt and MCP servers. Does Claude Managed Agents have a proper home for those settings, ideally with versions?**

It does: the agent configuration. This is a reusable, versioned definition of what a session runs, and it covers five things: the model, the system prompt, the tools, the MCP servers and the skills. The prompt and the MCP servers that your team keeps changing both belong in it, and the same configuration can be used again for later sessions.

For trying out changes, the Claude Console has an agent builder, a visual interface in which you can create, configure and test agents.